A careful reviewer who came to Rust from another language has three doubts about a patch to the Anthropic SDK for Rust: a catch-all branch that skips some cases, a copied handle, and a lookup by name that looks as if it might crash. REVIEW.md in Anthropic's anthropic-sdk-rust repository lists all three under "Don't report these" in its rules for hand-written code.

The catch-all is a `_` arm in a `match`, and it is left alone when it passes over kinds of block or event that the code has no use for. The copy is a `clone` of a `Client` or of a resource handle, which is also left alone. The lookup reads a `serde_json::Value` by key, and the file gives the reason it goes unreported: the read gives `null` and does not panic. He deletes all three draft comments.